# How to Receive Pushed Files in Hardware Buddy Firmware

These steps cover the per-file handling on a device that accepts folder push from the Claude desktop app over the Hardware Buddy BLE protocol. Folder push is the transfer that starts when a user drops a folder on the Hardware Buddy window. The desktop sends each regular file in that folder, skipping dotfiles and not recursing into subfolders.

1. **Check the path when `file` arrives.** The command looks like `{"cmd":"file","path":"manifest.json","size":412}`. The desktop forwards whatever filenames the dropped folder contains, so validate `file.path` before writing. Reject `..` and absolute paths, unless your filesystem holds nothing you'd mind being overwritten.

2. **Ack the file.** For an acceptable path, reply with `{"ack":"file","ok":true}`.

3. **Decode and append each chunk.** Data comes as repeated `{"cmd":"chunk","d":"<base64>"}` messages. The desktop waits for your ack before it sends the next one, and this sequential order means that you don't need to buffer whole files. Report your progress in `n`:

```
{"ack":"chunk","ok":true,"n":<bytes_written_so_far>}
```

4. **Finish on `file_end`.** When `{"cmd":"file_end"}` arrives, answer with the final size:

```
{"ack":"file_end","ok":true,"n":<final_size>}
```

5. **Expect the sequence again.** Steps 1 to 4 repeat for each remaining file.

A separate duty of the same firmware is to report the state of the link that carries these files. Once the BLE link is encrypted, include `"sec": true` in the `data` of your ack to `{"cmd":"status"}`. If your device doesn't bond, send `false` or omit the field.